The 1M-token context window is the size that most Claude models have. It is not universal: some models have a 200k-token window, so the figure depends on which model a Claude API request uses. Whatever its size, the window is shared between the conversation history and the new output that Claude generates. The All models table lists each model's context window and output limit.